A travel agency's tool sends three tour itineraries early in a chat and a fourth a few turns later. Under each answer it should name the itinerary that the evidence came from, but the developer's labels go wrong after the fourth arrives, because the code restarts its count with every message.

With the citations feature of the Claude API, each citation includes a document index that identifies its source document. The index is 0-indexed according to the list of all documents in the original request, and that list spans all messages. The first three itineraries are 0, 1 and 2, and the later one is 3.

The fix is one list of labels in request order, shown here in Python:

```python
labels = ["Alps", "Coast", "Lakes", "Desert"]  # indices 0 to 3
```

A citation's document index then selects the label. Every document needs `citations.enabled=true`.